A translation agency runs its agent's browser in one container and its shell in another. A client's document finishes arriving during a `read_page` call, and the developer is about to tell Claude the folder where it was saved.

The browser use tool (`browser_toolset_20260801`) reports completion with a `download_completed` entry in `browser_state.state_changes`, placed on the result of whichever later call is running when the download ends. It carries `download_id` (assigned by your application) and `url`, with optional `path` and `size_bytes`.

Add `path` only if another tool in the same environment, such as the bash tool or `file_upload`, can read the file there. If no tool can, as when the agency's shell can't see the browser's folder, leave it out, and `download_id` is the download's only identifier:

```json
{
  "type": "download_completed",
  "download_id": "dl-2",
  "url": "https://example.com/jobs/brochure.docx",
  "size_bytes": 90412
}
```